**What do users see when I push a new Claude Desktop version while the app is open?**

*Auto-updates are blocked on our fleet. If I install a newer build mid-day, does Claude notice?*

With `disableAutoUpdates` on, Claude Desktop shows a restart notice in the sidebar when a newer version is installed while the app is open. If you want Claude to restart by itself when nobody acts on the notice, turn on `installedUpdateEnforcementEnabled` (since version 3.6556.1).

Windows has two caveats. The notice covers installs from the MSIX package only, not the Microsoft Store version or the .exe installer. Switching to the newer version may also end the tasks of other users who are signed in on the same device.